**Q: Aren't a Console Admin API key and an `org:admin` token just two formats of the same secret?**

They both manage a whole Claude Console organization, but they differ in how long they live and in whom they represent.

A Console Admin API key is a stored secret. You select an expiration when you create it, copy the secret once, and keep it in a secrets manager. It belongs to the organization, and no individual person owns it.

A token with the `org:admin` scope is short-lived, and it has an identity: it acts as a person or as a service account. That makes it a fit for someone at a terminal or for an automated job whose platform has an identity provider.